**"the response could not be completed to match the schema"**

A 400 error with the text "the response could not be completed to match the schema" means Claude's JSON output couldn't be made to fit the request's schema. In streaming requests the same failure terminates the stream with an error, possibly without an explanation. This is how Amazon Bedrock reports the condition that, for models later than Claude 5.5, the Claude API signals in a 200 response through the stop reason `schema_enforcement_failed`.